# Sequence: From Role Check to Delivery in an Infringement Triage

This is how the `infringement-triage` skill, part of the ip-legal plugin in Anthropic's claude-for-legal repository, instructs Claude to handle the output stage when the user is not a lawyer.

**The memo takes its standard shape.** The work-product header from `## Outputs` in `~/.claude/plugins/config/claude-for-legal/ip-legal/CLAUDE.md` goes at the top. The title reads "Infringement Triage — [right] (NOT A FINDING)", where the right is trademark, copyright, patent or trade secret. A triage result of GREEN, YELLOW or RED follows, with a single sentence explaining why.

**Before issuing it, the role is checked.** Claude reads `## Who's using this`. A role of Non-lawyer activates the gate.

**The warning is given.** It begins, "This output is a research triage, not legal advice." It then names the consequences of acting on the triage alone. A baseless assertion can bring Rule 11 sanctions, and a threatening letter creates declaratory-judgment exposure. Patent matters carry treble damages, and unfair-competition cases carry fee awards.

**A 1-page brief is generated.** It sets out the right, posture, facts and evidence, factors and defenses, plus three questions for the attorney.

**Referral routes are offered.** US users start with the state bar, and users in England and Wales with the SRA or Bar Standards Board. The Law Society is the route in Scotland, Northern Ireland, Ireland, Canada and Australia. A patent attorney in the US must be registered before the USPTO, while other jurisdictions have their own patent office registers. INTA keeps a global directory of trademark practitioners.

**Both documents are delivered.** The user receives the triage alongside the brief.